**scripts/ft_tools.py in the Clinical Trial Forecast skill**

`scripts/ft_tools.py` is the script that prepares prompts in Clinical Trial Forecast, a skill in the anthropics/life-sciences repository that estimates the probability that a registered clinical trial meets its goal. For each step, the script writes the whole prompt to a file and fills every `{{placeholder}}` from `project.json` and the files on disk. The step's brief names that file, and the helper agent doing the step is told to read it and follow it. Helpers do not fill the placeholders in `prompts/` by hand.